"Claude Code: Foundations", Anthropic's introductory webinar on the Claude Code coding tool, covers three things in one hour. It goes from a cold install to a fixed bug, it teaches Claude the rules of a codebase, and it shows how teams scale a single agent into a fleet.